**Three host keys that skip the managed-settings merge rules**

Policy-tier settings that a TypeScript Agent SDK host passes in `managedSettings` normally follow merge rules on machines with admin-deployed managed settings. Three keys can be taken directly from the payload instead. The `ENABLE_TOOL_SEARCH` env entry qualifies from Claude Code v2.1.247. `modelPricing` qualifies from v2.1.246, provided that no managed source sets it. The host's model configuration qualifies from v2.1.222. This direct reading applies to a host that sets `CLAUDE_CODE_PROVIDER_MANAGED_BY_HOST`.